**`memory_id` filter on List Memory Versions**

The `memory_id` query parameter restricts List Memory Versions, the Claude API's beta endpoint for a memory store's history, to the versions of a single memory, identified by its `mem_...` ID. Deleting the memory does not stop the filter from working. As long as that memory's versions are retained, the results include the version whose `operation` is `deleted`.

```bash
curl "https://api.anthropic.com/v1/memory_stores/$MEMORY_STORE_ID/memory_versions?memory_id=mem_011CZkZ9X2dpNyB6YbtxvB6e" \
    -H 'anthropic-version: 2026-10-21' \
    -H 'anthropic-beta: agent-memory-2026-07-22' \
    -H "Authorization: Bearer $ANTHROPIC_API_KEY"
```